**What's the first trend in Anthropic's 2026 Agentic Coding Trends Report?**

Trend 1 is that the software development lifecycle (SDLC), the sequence of stages software goes through from planning to release and iteration, changes dramatically. It appears under the heading "Foundation trends: The tectonic shift." The report separates two years. It says that in 2025, agentic AI changed how a large swath of developers write code. For 2026 it makes a forecast: that year is poised to be when the systemic effects of the shift reconfigure the SDLC and reshape software engineering roles. The claim about 2025 concerns coding practice, while the forecast for 2026 concerns the whole lifecycle and the jobs within it.